# How to run a CI job on shared project settings only (Python Agent SDK)

This procedure makes a Python Agent SDK script use the settings committed to a repository and skip the user and local settings files on the machine that runs it.

**1. Pick the source.** The `setting_sources` option of `ClaudeAgentOptions` takes a list of `SettingSource` values, which are `"user"`, `"project"` and `"local"`. They decide which filesystem configuration the SDK loads. For a CI job, list `"project"` alone.

**2. Pass it to `query()`.**

```python
import asyncio
from claude_agent_sdk import query, ClaudeAgentOptions


async def main():
    async for message in query(
        prompt="Run CI checks",
        options=ClaudeAgentOptions(
            setting_sources=["project"]  # Only .claude/settings.json
        ),
    ):
        print(message)


asyncio.run(main())
```

Of the three settings files, only `.claude/settings.json` is read; user and local settings are ignored.

**3. Confirm that project instructions arrive.** CLAUDE.md project instructions load when `"project"` is in `setting_sources`, so this list also brings them in. Keep `"project"` in the list if you edit it later and still want CLAUDE.md.

**4. Layer code-level options on top with care.** Options passed from Python combine with the loaded file in two different ways:

- Permission rules given in `allowed_tools` or in the `settings` option are added to the rules from the file. They do not replace them.
- For most single values, Claude Code prefers the value in `settings` over the value in the file.

**5. Account for managed policy.** If managed policy settings apply where the job runs, they take precedence over most programmatic options. An option set in the script can therefore lose to policy even though the script is correct.